**Claude Memory Across Chat and Cowork: A Briefing**

An entry in the Claude changelog announced a change to Memory, the Claude feature that retains information for later use. Its headline made two points: "Memory now works across chat and Cowork, and you decide what is in it." The entry specified that memory works across chat and Cowork in the cloud.

*What changed.* Chat is where a user holds a conversation with Claude, and Cowork is where a user moves on to a task. What Claude remembers in chat now comes along into Cowork. The stated benefit is that users don't have to re-explain themselves when they go from a conversation to a task.

*How users control it.* The second half of the announcement concerns who decides what memory contains. Everything Claude remembers appears in a list under Topics, found in Settings > Your Claude. A user can edit any item in that list or delete it.

*Who has it on from the start.* Memory is on by default for four plans: Free, Pro, Max, and Ultra. Team and Enterprise plans follow a different rule. There, admins control whether memory is available, using Organization settings, and memory stays off for each individual user until that user turns it on.